Code can sit behind an authentication step and still count as pre-authentication if that step demands no secret. When the only thing guarding a path is a mechanism satisfiable without a secret, namely anonymous, null or "none" authentication, the authentication boundary, where the peer's identity is established, has not been crossed. This rule is applied by the Early Reachability Audit, stage 2 of the attack-surface-analysis skill in the Claude Security plugin.